Daniel's company runs the Claude Desktop **Code** tab on a third-party provider, meaning a service such as Amazon Bedrock in place of Anthropic's API. His new sessions still show the environment selector, which sets where Claude runs, above the prompt box. He wants it under the box, as on a coworker's machine.

What he has is the earlier layout, and with a third-party provider the way out of it is updating Claude Desktop. The version he needs depends on where his sessions run:

* Sessions on his own computer need v3.1623.0 or later.
* Sessions on his organization's infrastructure need v4.29.0 or later, which comes from his administrator.

Daniel isn't sure which case applies to him, so his first step is to ask the administrator where his sessions run.